# Glossary: three Claude API request headers and the errors tied to them

**`x-api-key`** carries an API key to the Claude API. It is the wrong place for an OAuth bearer token: a token sent here is answered with 401 `authentication_error`. A request that arrives with neither this header nor `Authorization` also gets a 401. The Python and TypeScript SDKs do not produce such a request when they have no credential. They fail before sending, which leaves no 401 for application code to catch.

**`Authorization`** carries an OAuth token in raw HTTP calls, in this form:

```
Authorization: Bearer <token>
```

It can hold an API key as well. Releases of the SDKs and of the `ant` command-line tool that send API version `2026-10-21` by default put the key in `Authorization: Bearer`. Microsoft Foundry clients are the exception and do not. The difference matters when traffic passes through a proxy or gateway that reads only `X-Api-Key`: the key is not in the header that the gateway inspects, and calls fail with 401. Changing the gateway to read `Authorization` resolves it.

**`anthropic-beta`** holds beta values. A value that the API does not accept leads to a 400 `invalid_request_error` with this message:

```
Unexpected value(s) `<value>` for the `anthropic-beta` header.
```

Two causes share that wording: the value does not exist, or it exists and is not enabled for the caller's organization. Nothing in the message separates them, so a correct spelling does not guarantee that the header is accepted.